# Walkthrough: tracing a flagged message to its Claude Managed Agents session

A team on Claude Platform runs sessions on Anthropic's Claude Managed Agents service and receives a Safety Case, a case from Anthropic that they must investigate. They want the session ID behind each flagged message. The tool is the Safety Cases API, a beta part of the Compliance API.

**Collect the IDs.** The Safety Case's `transcripts` list has two entries. Each carries an `item_id`, which is the value to send when reading that message.

**First message: the read succeeds.** The result is a `compliance_review_item`. Its top level has `item_id`, `organization_id`, `created_at`, `content_expires_at`, `workspace_id`, `actor`, `user_profile_id`, `read_reason`, and `details`. Here `read_reason` is `{"type": "safeguards_review"}`. Inside `details` are `type`, `message_id`, `model`, `content`, and `content_unavailable_reason`. The team takes the session ID from `details.content`, the same way they would from a Transcript file, which is the file that Anthropic writes for a message to the workspace's Case bucket.

While reading the stored `request` and `response`, they allow for Anthropic's edits. Thinking blocks are gone, MCP server tokens are redacted, some URLs show only the host, and an image or a document can be swapped for resized images or a placeholder. A `null` `response` means none was stored.

**Second message: the read returns 404.** Some flagged messages from Managed Agents sessions do this. The team opens the Transcript file in the workspace's Case bucket and reads the session ID there.

Their parser accepts unfamiliar `actor`, `read_reason`, and `content_unavailable_reason` types, because Anthropic can add more.